Helen Okafor, a general counsel, answered the setup questions for her employment-law assistant a while back and no longer remembers what she told it. Before changing anything, she wants to see everything on record.

Running `/employment-legal:customize`, a skill in the employment-legal plugin of Anthropic's anthropics/claude-for-legal repository, addresses this. After reading the config, Claude is told to show a grouped map of the practice profile (the plugin's saved settings), with a one-line summary of each current value. The map has ten groups:

1. Company / who you are
2. Jurisdictional footprint
3. Risk posture
4. People
5. Hiring review
6. Termination review
7. Handbook
8. Investigation preferences
9. Workflow
10. Integrations

Claude is then to ask what she would like to adjust. Helen can pick a group or describe the change in her own words.